**What `distinct_user_count` and `invocation_count` treat as use.** These two fields of the Claude API's beta Get Skill Usage endpoint (`GET /v1/organizations/analytics/skills`; Claude Enterprise plan, `read:analytics` scope) count a skill only when it is explicitly activated. Activation means that the model invokes the skill, or the user invokes it through its slash command, and the skill's instructions are read into context as part of that step. A skill that is merely installed or listed as available is not counted. Neither is one whose content reaches the context without activation because it was preloaded, hook-injected or read as a plain file.